**Questions and Answers: Governance and Speed at Gradial**

*What is Gradial?*
It is an AI-native platform made by a North American software startup. For enterprise teams, it executes the operational work that turns a marketing brief into a live campaign. Governance and QA are among the jobs its AI agents handle, along with content authoring, asset tagging and AI search optimization.

*Why do enterprise campaigns take so long to launch?*
Anthropic's case study on Gradial and Claude Opus 4.7 says teams face 20-plus operational steps after the brief and before launch. QA and stakeholder approval chains are on that list, as are brief building, authoring, design, asset tagging, and coordination across fragmented tools and agencies. The result can be a timeline measured in weeks.

*Which checks does Claude help with?*
Three kinds are named: brand compliance checks, accessibility validation against WCAG 2.2, and content QA against customer-defined rules.

*Does every output get checked?*
Yes. Every output gets validated before it goes live.

*What does Claude do when a new customer joins?*
During onboarding, Claude processes brand guidelines, design system documentation and component libraries. From these materials it extracts the structured rules that power downstream execution.

*How can a governed process also be faster?*
Gradial's explanation rests on first-pass accuracy, meaning how often content is right the first time. Content with higher first-pass accuracy clears governance checks sooner, and Gradial reported that this translated to 90%+ faster time-to-live for campaigns.

*Is there a figure for a specific customer?*
One technology customer saw campaign execution time become 90% faster with Gradial using Claude Opus 4.7.